An aquarium-supply shop's support bot runs on Claude Haiku 5.5, and its developer attached the advisor tool so that hard water-chemistry questions could go to Claude Opus 5.5. Answers look no different from last week's.

The first thing to count is how often the executor, the model answering the customer, actually called its advisor. The count can be zero. Anthropic's GPQA Diamond runs of October 7, 2026 added the tool with no prompt asking for consultations, and neither Claude Haiku 5.5 nor Claude Sonnet 5.5 called the Claude Opus 5.5 advisor on a single question. The pairings edged out the lone executors by 0.5 points (Haiku 5.5) and 1.0 points (Sonnet 5.5), both within run-to-run noise.

Those runs did not test a prompt that requests consultations. The developer can add one, then recount the calls and rescore the answers.